A complaint was served on a clinic client today. Eleanor, a student on the case, knows the local rule gives a set number of days to answer and hopes the software will just tell her the date.

The /deadlines skill in the legal-clinic plugin (anthropics/claude-for-legal) does not do that. It does not calculate deadlines from triggering events such as service of a complaint. Its own example is an answer due in 21 days under local rules: the student does that math using the rule and logs the resulting date.

The skill states its reason directly: "Doing the math autonomously creates a liability the skill shouldn't own; rules vary by jurisdiction and court." So Eleanor looks up the governing rule, counts the days herself, and enters the result with `/deadlines --add`.